**Searching a Word document by theme instead of keyword**

A question like "Where does this agreement address termination?" is about a topic, so a list of keyword hits alone is not what the reader is after. What helps is a set of passages matched by theme, each of which jumps to its place in the file when clicked. That is semantic navigation, offered by the Claude for Word add-in in Microsoft Word to users on Pro, Max, Team, and Enterprise plans.